Quick iteration and lower development cost matter when an idea is still being prototyped, when spending must stay low, when latency limits are tight, or when simple tasks arrive in large volume. A developer in any of these positions can implement with Claude Haiku 5.5, test the use case thoroughly, and compare the results with the application's requirements. For many common applications this is often enough. On Claude Platform, this route is the efficiency-first approach to model selection.